Legal teams that use LawVu, SimpleLegal or Onit keep those systems when they adopt Anthropic's plugin for in-house litigators, because the plugin is not a matter management system. It is positioned next to them, as a structured reasoning layer and what its README calls a thinking partner. The intended user is counsel responsible for many matters simultaneously, with outside firms running most of them. The plugin is `litigation-legal`, the Litigation Counsel Plugin in the anthropics/claude-for-legal repository.